Sending a user profile ID tells Claude which of your end customers a request is for. On Amazon Bedrock and on Claude Models on Google Cloud (Google managed), the request can come back successful without that result confirming that the ID belongs to any user profile of yours. Two practices follow for these platforms. Every ID you send should come from a user profile that you created yourself. Every request that carries one should originate in an AWS account or Google Cloud project that you linked to the organization that creates your user profiles.